**Q: A Claude Code session running in our Slack channel says we hit a monthly spend limit. Does that mean the whole organization is out of budget?**

Not necessarily. Check whether the message says `channel's`:

```text
You've hit your channel's monthly spend limit · an org owner or channel manager can raise it in the channel's Claude settings
```

This limit is the budget of the one Slack channel that the session runs in, so your organization may still have budget outside that channel. An organization-wide limit has different wording, `You've hit your org's monthly spend limit`.

To lift the channel's limit, ask an org owner or the channel's manager to raise it on claude.ai, in the channel's Claude settings.